An internal catalog at a law firm stores one row per Claude plugin, keyed by what the plugin is called. Two different plugins called the same thing overwrote each other. Later a paralegal renamed her own plugin, and the catalog showed one entry vanishing and a new one appearing.

Both bugs follow from how the Plugins API for Claude Enterprise organizations treats the `name` field. A plugin's `name` is unique within its marketplace, not across the organization, so two marketplaces can each hold a plugin with the same `name`. For an organization-owned plugin the `name` is fixed. For a member's own plugin, it changes if the member renames the plugin in claude.ai.

The catalog should key its rows on the plugin's `id`, which is prefixed `plugin_`, and show `name` next to `marketplace_id` so readers can tell same-named plugins apart.